A logistics company runs a freight-quoting agent on a self-hosted Claude Managed Agents server, with model calls going to Microsoft Foundry. The agent names `claude-opus-5-6`, but the team's Foundry deployment of that model is called `team-a-opus`. A developer is about to edit the agent definition to use the local name.

The translation belongs in the server's settings file. When a cloud account has a model under a different ID from the one that the server sends, `model_id_overrides` under `inference` maps the Claude API ID to the account's ID:

```yaml
inference:
  provider: foundry
  foundry:
    resource: my-resource
  model_id_overrides:
    claude-opus-5-6: team-a-opus
```

Both IDs must name the same model. The server builds each request for the model that the agent names, so the mapping renames a model and cannot be used to substitute a different one.